Searching the client object for a dedicated picture method, a developer on a lost-and-found app for a transit system comes up unsure. Her text chat already works, and now riders need to ask about photos of found items.

Vision in the Claude API TypeScript SDK uses the regular `client.messages.create` call she already has. The change is in the user message: `content` becomes an array of blocks. In both the URL pattern and the base64 pattern, the image block comes first, and the text block with the question or instruction follows it.

```typescript
const response = await client.messages.create({
  model: "claude-opus-5-6",
  max_tokens: 16000,
  messages: [
    {
      role: "user",
      content: [
        { type: "image", source: { type: "url", url: itemPhotoUrl } },
        { type: "text", text: "What color is this umbrella?" },
      ],
    },
  ],
});
```

For a PNG held locally, she keeps the same order and replaces the source with `{ type: "base64", media_type: "image/png", data: imageData }`, where `imageData` is the base64-encoded file.